# Glossary for a model change in Claude Managed Agents

These terms come up when an agent in Claude Managed Agents (beta) moves to a different Claude model. On Amazon Bedrock, some details differ.

**Advisor.** A second model that the agent consults. When the agent's model changes, the advisor may have to change with it.

**Valid pair.** A permitted combination of agent model and advisor model. The API checks the combination that would exist after an update and answers with a 400 error if it isn't valid. For that reason, an advisor that doesn't pair with the new model gets its own new model in the same update.

**Placeholder advice.** What the client sees with some advisor models. The agent reads the complete advice, while the client receives only a placeholder. The new agent model might pair only with an advisor that works this way, so an application that reads the advice in code should check how consultations work before changing either model.

**Session override.** A model supplied when a session is created, used in place of the agent's model. An override naming a supported model replaces the agent's retired model for that one session. An override naming a retired model returns a 400 error. Code that already overrides the model needs the new model and its settings set in the override during a migration.

**Existing session.** A session that has already been created. Its model can't be changed. After its agent's model is retired, no new turn succeeds, and the way forward is a new session created with the updated agent.

**`model_request_failed_error`.** The type of the `session.error` event that each new turn in such an existing session fails with.